If a user actually needs Zoom meeting semantics, Claude is told not to suggest the Video SDK. The reverse case has its own rule: for a user who needs a fully custom session product, the Meeting SDK should not be recommended. Both warnings are guardrails in choose-zoom-approach, the skill that the partner-built Zoom plugin in Anthropic's knowledge-work-plugins repository uses for picking a Zoom architecture.